A Claude Code turn that halted with no retry after its streaming connection closed partway was the behavior before v2.1.214, and the error it left contained `Socket is closed`. Moving to v2.1.214 or newer and resending the message is the remedy. Continued failures behind that proxy call for the connection checks that apply to `Unable to connect to API`, plus a look at the proxy configuration. The command that performs the upgrade is `claude update`.